**Review comments on a draft "POSIX over MCP" design**

The draft under review assumes that the Model Context Protocol (MCP) will mirror each POSIX filesystem call on its Resources primitive. These comments compare it with the charter of the MCP Filesystems Working Group.

**On the premise.** The group does not aim at a complete mapping of POSIX or of another operating system's filesystem API. It will choose the semantics that fit a client-server protocol and record the rationale for exclusions. Please drop the one-to-one assumption.

**On directory listing.** The draft treats `resources/list` as if it returned one folder's children. That operation is flat. The group will investigate an operation analogous to `readdir` that enumerates one level below a URI, traversal of a whole subtree, and the relationship of both to `resources/list`. Mark this as pending.

**On `seek`.** The draft depends on it. Whether the protocol can support a `seek` operation is an open question within the group's study of read semantics. The same study covers bulk reads, where one request fetches several URIs.

**On `stat`.** The draft expects every field an operating system would report. The metadata read that the group plans to define answers three things for one URI: existence, size and last-modified. It does so without fetching the body.

**On writes.** Create, update and delete are the operations the group plans to define. They belong to the same work item as `stat`.

Note the difference in commitment: the charter says "investigate" for listing and read semantics, and "define" for write and metadata operations.